Kenji, a graduate student who uses VoiceOver, set up Claude Code on his Mac so that it speaks cleanly. Then he logged in to his lab's compute server over SSH, started Claude Code there, and got boxes and spinners again.

His configuration is on the wrong machine. For Claude Code's screen reader mode, which replaces the visual terminal interface with plain, linear text, the environment variable or setting has to be on the remote machine where Claude Code runs. After connecting, Kenji can run this in Bash or Zsh on the server:

```bash
export CLAUDE_AX_SCREEN_READER=1
claude
```

Adding the `export` line to his shell profile on the server keeps it for future shells. Alternatively, he adds `"axScreenReader": true` to his user settings file on the server, which covers every session on that machine.